**Q: So when Zoom tells me Smart Summary is supported but switched off, I figure the plugin's example just turns it on every time. Is that what it does?**

Not every time. In the Zoom Meeting SDK for Windows, `onSmartSummaryStateSupportedButDisabled` passes an `IMeetingEnableSmartSummaryHandler*`, and the Zoom plugin's example (from Anthropic's knowledge-work-plugins repository) checks `IsForRequest()` on it first. When that returns false, the current user can enable the feature directly with `EnableSmartSummary()`. The example treats a true value as a request from another user, which the host should decide on, and it makes no enable call in that branch. It also skips everything if the handler is null.

```cpp
if (handler) {
    if (handler->IsForRequest()) {
        // This is a request from another user
        // Host should decide whether to enable
    } else {
        // Current user can enable directly
        handler->EnableSmartSummary();
    }
}
```